A warehouse app has an agent that adjusts stock counts through strict tool calls. The developer asks what to do on the rare turn when the arguments don't fit the declared shape, or when the stream breaks halfway through a call.

The app uses message threads on the Claude API (beta, header `message-threads-2026-08-12`), which keep the conversation on the server between requests. On models later than Claude 5.5, a response that doesn't match the schema can stop with `stop_reason` `schema_enforcement_failed`. If a stream has already sent part of a strict tool call, it can end with an `error` event instead.

In either case, don't run the tool calls in that response, and don't continue the thread, even if the API stored the response. Apply the same two rules when a stream drops on a request with a strict tool or a JSON output format. Recovery is a new create request without that response.